**Q: Another team runs `ant beta:worker poll` with zero credential plumbing, while ours has a `jq` line extracting a secret. Did we overbuild?**

If your command includes `--on-work`, you need that line. For Claude Managed Agents (beta), `ant beta:worker poll` without the flag claims and runs sessions in one process, and it passes along each work item's secret (the per-session credential from Anthropic) itself. Once you add `--on-work`, your script sits between the claim and the worker, so forwarding falls to the script. The work item arrives as JSON on standard input:

```bash
ANTHROPIC_WORK_SECRET="$(jq -r '.secret // empty')"
export ANTHROPIC_WORK_SECRET
```

Then hand the variable to the container with `-e ANTHROPIC_WORK_SECRET`. Only the sandbox that serves that session should receive it, and it should never be logged.